Daniel has inherited an inventory system built by a team that left the company years ago. Most of the code is not his, and he has no clear picture of how its parts fit together or where it might be attacked.

Scan Codebase, an option of the Claude Security plugin for Claude Code (in beta), suits his case because it covers the whole repository, including code the user didn't write. It maps the repository's architecture, threat-models every component, fans research agents out across the code, and verifies what those agents find.

To run it, Daniel installs the plugin, runs `/claude-security` in Claude Code, and chooses Scan Codebase.